**Q: I'm writing raw HTTP calls to the Safety Cases API. I figured `anthropic-version` isn't needed for a compliance endpoint, especially since we go through AWS. Can I skip it?**

Keep it. Send the `anthropic-version` header on every request to the Safety Cases API, whether the call lists cases, reads one, or submits a response. The rule doesn't vary by platform: it holds on the Claude API, on Claude Platform on AWS, and on Claude Models on Google Cloud (Anthropic managed). The API, part of the Compliance API, is in beta on each.

The header you can omit on Claude Platform on AWS is a different one, `anthropic-workspace-id`, which Safety Cases API requests there don't need.